**We build on the Claude Console and I'd like to fetch plugin version history over the API. Is that turned on for us?**

It isn't. Anthropic's Plugins API, which includes List Plugin Versions (`GET /v1/organizations/plugins/{plugin_id}/versions`), is available only to Claude Enterprise organizations. Claude Platform organizations, meaning the ones managed in the Claude Console, cannot use it. There is a second exclusion as well: organizations that have HIPAA readiness enabled don't get the Plugins API. So before writing code against this endpoint, confirm two things about the organization you plan to query: that it is a Claude Enterprise organization, and that HIPAA readiness is not enabled on it.